Players of a tabletop strategy game can ask a rules assistant questions about the board, and nearly every request includes the same map image. The publisher's developers work on AWS, would like to upload that map once and refer to it afterward, and assumed that any AWS route to Claude would behave alike.

The two routes differ for vision, Claude's image input feature. Claude Platform on AWS has the same vision availability as the Claude API: the Messages API and Claude Managed Agents, all models, and no added restrictions noted. Amazon Bedrock limits image sources to base64-encoded data in both APIs.

The upload-once pattern uses a `file_id` returned by the Files API as the source of an `image` content block. Amazon Bedrock's base64-only rule excludes it, so the map would be embedded in each request. Claude Platform on AWS, which carries no base64-only note, suits this assistant better.